A request addressed to `claude-opus-5-5` may be answered by `claude-opus-4-8` if the first model declined and the second was on the fallback list of the beta client-side fallback middleware. An app that displays or records the serving model shouldn't copy the requested name. The response itself carries the answer, as it does with server-side fallback: `fallback` blocks show the handovers, and the Python SDK exposes the answering model as `response.model`.

```python
response = stream.get_final_message()  # when streaming
print(response.model)
```